**I want to cap how often and how long the advisor answers in my Claude Managed Agents setup. Same knobs as the tool version, right?**

Those knobs aren't there. The advisor in Claude Managed Agents (a second model the agent consults) has no `max_uses` option, no `max_tokens` option and no `caching` option. It isn't a tool definition at all. It is configured as the `advisor` member of the agent's `multiagent` block, with the value `{"type": "enabled", "model": ...}`.

If your plan depends on setting `max_uses`, `max_tokens` or `caching` for the advisor, that plan doesn't carry over to a Managed Agents session. Expect one more difference: advice arrives as thread events on the session's event stream rather than as `advisor_tool_result` blocks.